Enterprise Frontier Safeguards (EFS) includes an optional setting called **Policy for new workspaces**. It covers the whole organization and makes workspaces created afterward use EFS controls, with settings that you select. EFS is in beta on Claude Platform. Both creating the policy and editing it later happen in the Claude Console: open the Data retention page, select **Organization** at the top, and find the policy by name.